**Handling `meeting.rtms_started`**

`meeting.rtms_started` is the event that the Zoom plugin's RTMS bot example turns into connection details. The plugin is a partner-built Claude plugin in anthropics/knowledge-work-plugins; RTMS means Real-Time Media Streams. The handler reads four fields from `event.payload.object`, then looks up the meeting UUID in the `pendingConnections` Map. A waiter found there is resolved and removed. Without one, `connectToRTMS` is called directly.

```javascript
const rtmsInfo = {
    meetingUuid: event.payload.object.uuid,
    signalingUrl: event.payload.object.signaling_url,
    mediaUrl: event.payload.object.media_url,
    sessionKey: event.payload.object.session_key
};
const waiter = pendingConnections.get(rtmsInfo.meetingUuid);
if (waiter) {
    waiter.resolve(rtmsInfo);
    pendingConnections.delete(rtmsInfo.meetingUuid);
} else {
    connectToRTMS(rtmsInfo);
}
```